**Picking a Claude Platform workspace for our key. Any constraint on the workspace itself?**

*We have a few workspaces with different configurations, and I'm deciding which one gets our KMS key.*

Check data retention first. On Claude Platform, a workspace that has a customer-managed encryption key (CMEK) attached must retain data. CMEK is the arrangement in which you create a key in AWS KMS, Google Cloud KMS, or Azure Key Vault and Anthropic uses it to encrypt certain data at rest.

Settle this before attaching, since you can't remove or replace the key afterward. If zero data retention (ZDR) is part of your setup, read Anthropic's guidance on CMEK, data retention, and ZDR, which covers using a key with ZDR and what Anthropic can preserve outside your key.